**Q: We have a really long Slack thread about a fix, too long to forward. If I paste its link for Claude, it'll go and reply over in that thread, right?**

Pasting the link is the right way to hand Claude Tag a discussion that is too long to forward, but Claude doesn't move over there. It works in the thread where you pasted the link, not in the thread you linked. That means it uses the connections of the channel you pasted into, and that channel can see the result.

One condition applies to reading the link: Claude must be a member of the linked channel if it's public, and it can read a private channel's threads only from inside that channel.